In one commit, a developer of a résumé-screening tool shortened the prompt, lowered effort and swapped the Claude model. Spend fell, the eval score fell too, and there is no way to tell which edit did the damage.

Since the project has an eval, a set of checks that scores output quality, Claude API cost levers should be applied as a hillclimb:

1. Make one change.
2. Test it against the eval.
3. Keep it or revert it.
4. Move on to the next lever.

The developer should undo the bundled commit and replay the edits singly. The prompt trim goes first, because input-token hygiene is a free win. Effort and model choice follow, because they are tradeoffs that exchange cost for intelligence. Each result then belongs to one lever, and only the harmful change gets reverted.